**I want a strip at the top of Claude Desktop that stays put. I filled in text and colors under `banner`, but nothing shows.**

You most likely left out `enabled`. In Claude Desktop on 3P, the object key `banner` ("Organization banner" in the app, available since 1.7196.0) shows a persistent banner across the top of the app window after sign-in. Its `enabled` boolean is what turns it on. When `enabled` is false or unset, the other banner fields are ignored, however complete they are.

```json
{
  "banner": {
    "enabled": true,
    "text": "Pilot deployment: send feedback to the IT team"
  }
}
```

Check the result while signed in, because the banner appears after sign-in.